The suggested test prompts for the customer-support breakout in Anthropic's agent-sdk-workshop repository are four messages to send to the tier-1 support agent. One covers the whole queue, and the others each target a single mock ticket:

- "Work through all open tickets in priority order."
- "Triage T-1050. The customer sounds angry — be careful."
- "Is T-1048 something I can fix or does it need engineering?"
- "Draft a reply to T-1049 that's friendly but takes under 10 seconds to read."